An auction house runs a Go service that syncs Claude's Slack settings and retries every failed call alike. Some calls succeed on the second try, while others fail forever and clog the queue.

The service uses the Claude Tag API (beta, Claude Enterprise organizations only), whose `include_inherited` parameter, `IncludeInherited` in Go, asks for the values that apply after inheritance. That parameter has two failure cases, and they need different handling:

* **`503`:** The parameter is `true` and the API can't read one of the levels, such as the workspace. Send the request again.
* **`400`:** The value isn't a boolean, or the parameter went out with a setup or an update. Correct the request.

A setup or update response always holds stored values. To see what applies after a change, the service makes the change without the parameter and follows it with a `GET` request that sets it to `true`.